**Identity provider control over invites, roles and membership in Claude Enterprise**

When an identity provider takes over part of user management for a Claude Enterprise (claude.ai) organization, the matching Admin API write stops being accepted. Automatic user provisioning through JIT or SCIM blocks the creation of invites. Role management by the provider, which comes with advanced SSO or advanced SCIM provisioning, blocks updates to a member's role. Membership management through SCIM provisioning blocks the removal of members. In each of these single sign-on setups, the rejected request comes back with status 400.